**Tasks and chats without memory**

A task or chat without memory in Claude Desktop on third-party (3P) has a one-way relationship with Claude's search of other sessions. Claude can't search from it, but other chats and tasks can find it. In Claude Desktop 20.10192.0 or later, the list of tasks, Claude's other means of reading the user's sessions, is also unavailable from such a task.